**Q: I have an admin API key. What has to happen in claude.ai before our company can manage a Slack workspace with Claude Tag?**

An organization owner connects the Slack workspace to your organization in claude.ai. As long as that connection stays active, your organization owns the workspace along with its channels. The act of connecting also sets the workspace up, so Claude Tag creates its settings record and the workspace appears in the Claude Tag API's lists. Slack Enterprise Grid works a little differently: after an owner connects a Grid, up to 200 of its workspaces are set up, and this happens shortly afterward, not at the moment of connection. The API is in beta and restricted to Claude Enterprise organizations.